Cutting effort and rewriting the prompt in the same round leaves a Claude developer unable to say which change produced a lower bill or a lower score. Keeping outcomes attributable means moving a single axis at a time while one tested configuration stays fixed. In an eval-driven cost search this practice is stated as one lever per round, with a frozen arm.